**I put my tester's email on the Test users list. Is that all the prep before deploying connector sign-up?** **Who can link** on my OAuth app's **Settings** tab reads **Test users only**.

**Answer:** You've finished one of three jobs. Under that setting, your login page needs work before the deploy as well. First, display the Claude sign-in button to test users alone, for example by checking a cookie. Leave it ungated and everyone who visits the login page sees a button that fails for them. Second, confirm that the login page identifies the browser you'll test with as a tester's. Then deploy and run the **Continue with Claude** test. Sign-up from your connector is a beta feature of Signing in with Claude.